An HTTP 200 together with a JSON body whose `kind` is `storage#bucket` tells you that Google accepted Claude's identity token and that the Cloud Storage call succeeded. You look for this pair after asking `@Claude`, in a Slack channel where the connection applies, to fetch a bucket's metadata from `storage.googleapis.com` and report the status code and response body. It is the success signal of the connectivity check for a Google Cloud identity connection in Claude Tag, covering both the token exchange and the API call.